**`error.type` on `anthropic.model_request`**

`error.type` is a string attribute that the Claude API sets on an `anthropic.model_request` OpenTelemetry span when that run of a model fails. Normally it holds the error type, for example `rate_limit_error`. A failure that came without an error response is recorded as `api_error`. The advisor tool follows a separate rule: for it, the attribute contains the `error_code` from the tool's error result.